Birdwatchers send an identification app two kinds of question: quick ones about common garden species and tricky ones about near-identical warblers. Caching and prompt trimming are already in place, and the developer asks what else can change the bill.

What remains on the Claude Platform includes the "tradeoff" levers, which exchange cost for intelligence. They are model choice, effort, output caps and session budgets, an elapsed-time clock, and multimodel architectures. Free wins such as prompt caching move a workload toward the cost-to-intelligence frontier; tradeoffs move it along that frontier.

The model, the effort level and the architecture can be chosen for each request. The app does not need one setting for everything. The developer can send garden-bird questions to a lower-cost model at lower effort, give the warbler questions more capability, and check accuracy on both groups.